**Will the export show who hearted an artifact? And people's profiles?**

*Curious what our Claude org export says about shared artifacts. Can I see which colleagues gave hearts, and do I get everyone's Claude profile?*

You get the hearts but not the names behind them. For Team and Enterprise plans, the Primary Owner's organization data export includes each shared artifact's Explore status and labels, what your organization features, and the hearts users gave, without names attached. Claude profiles aren't part of the organization export at all. A person's profile is found in that person's own export.